Some developers have a particular backup in mind, such as `claude-opus-4-8` behind `claude-opus-5-5`, and want a chat that switched models after a refusal to continue on the model that replied. Selecting the fallback models and holding each conversation on the one that answered are both possible from within a Claude SDK. Wanting them is a stated reason to use client-side fallback, which is in beta and limited to the Messages API.